Restoring service quickly tempts a pet-insurance engineer to copy the old keys and certificates into the fresh install, after an intruder reached the link between Claude and the quote-calculator server. For an MCP tunnel in Claude Enterprise, that shortcut is ruled out: the replacement for a compromised tunnel must use new tokens and a new certificate authority (CA).

The risk is concrete. Someone holding the connect token and a certificate's private key from the tunnel stack can run a proxy that Anthropic trusts and read your requests.

Delete the old stored credentials before you install, so that the new install doesn't use the old CA again. On Helm, these are the install's Secrets, such as `mcp-tunnel` and `tunnel-connect`. On Docker Compose, they're in the install's `data/` directory. If your security team needs evidence, first keep one copy in encrypted offline storage.